**Worked Example: Identifying the Contributor Under the claude-tag-plugins CLA v2.2**

Anthropic's claude-tag-plugins project uses the Individual Contributor License Agreement (CLA) v2.2. In it, "You" means the copyright owner, or a legal entity authorized by the copyright owner, that is making the agreement. Two hypothetical cases show how the definition and Section 4 apply.

**Case 1: a group of companies.** Company B makes a Contribution. The CLA treats the contributing entity and every entity that controls it, is controlled by it, or is under common control with it as a single Contributor. "Control" has three alternative tests:

1. the direct or indirect power to cause the direction or management of the entity, by contract or otherwise;
2. ownership of fifty percent (50%) or more of the outstanding shares;
3. beneficial ownership of the entity.

Suppose Company A owns exactly 50% of B's outstanding shares. The second test is met, so A controls B. If A also owns 70% of Company C, then B and C are under common control, and A, B and C count as one Contributor. Company D holds 10% of B but has a contract giving it the power to direct B's management, so it meets the first test and joins the group.

**Case 2: an employee.** An engineer writes a Contribution, and her employer has rights to intellectual property she creates that includes it. Section 4 has her represent that she is legally entitled to grant the license. Because of the employer's rights, she also represents that one of three things is true: she has received permission to contribute on the employer's behalf, the employer has waived its rights for her Contributions, or the employer has executed a separate Corporate CLA with Anthropic.